# Practice problems: web search and web fetch charges on the Claude API

These exercises use Claude Sonnet 5.6, whose base input price is $2 USD per million tokens, and assume no prompt caching.

**Problem 1.** A recipe assistant attempts 3,000 web searches in a week, and 120 of them fail with an error. What is the search fee?

*Answer:* $28.80. Web search costs $10 USD per 1,000 searches, or one cent each, and failed searches are not billed, so 2,880 are chargeable. Standard token costs for the search-generated content are added to this fee.

**Problem 2.** One search returns two results and another returns fifteen. Which has the higher search fee?

*Answer:* Neither. A search is one use however many results come back. The token side is where the amount of returned content matters, because results count as input tokens while Claude keeps searching within the turn and again in later turns of the conversation.

**Problem 3.** The assistant uses the web fetch tool on eight average webpages, two large documentation pages and one research paper PDF. Estimate the cost of that content as input to a single request.

*Answer:* About $0.39. Typical sizes are roughly 2,500 tokens for a 10 kB webpage, 25,000 for a 100 kB documentation page and 125,000 for a 500 kB PDF. The sum is 20,000 + 50,000 + 125,000 = 195,000 tokens. The eleven fetches add nothing themselves, since web fetch has no additional cost beyond standard tokens for content that joins the conversation context.

**Problem 4.** Which setting protects the assistant from accidentally pulling in something as large as that PDF?

*Answer:* The web fetch tool's `max_content_tokens` parameter, set to a limit that fits the use case and budget.